Authentication for the Anthropic Python SDK can use an API key or other options such as Workload Identity Federation. When the choice is an API key, its scope decides whether a request needs more information. A personal or service account key scoped to the organization has to be accompanied by the workspace ID, which is set in a request header named `anthropic-workspace-id`.